To add a single plugin directory to Claude Cowork, such as the Pitch Agent at `plugins/agent-plugins/pitch-agent/`, a user zips it and drops it in; any directory under `plugins/` works this way. To choose agents and verticals from a marketplace list instead, the user pastes `https://github.com/anthropics/financial-services`. Either path begins at Settings → Plugins → Add plugin, and both install content from Anthropic's Claude for Financial Services.